**`/schedule` in Claude Cowork**

`/schedule` sets up a recurring task in Claude Cowork when typed in the prompt; opening Scheduled in the Cowork sidebar is the other way in. For interview debriefs, this example runs the customized `/recruiting-pipeline` skill every weekday morning:

```
/schedule Weekdays at 9am. Check the hiring folder for candidates with all scorecards in, run /recruiting-pipeline on each, and write the brief to Hiring/<role>/debrief.
```

Cowork looks for candidates whose scorecards have all been submitted, so the brief is ready ahead of the debrief meeting.